Deleting an old bucket or directory right after reconfiguring storage would remove the place where earlier files still live. On self-hosted Claude Managed Agents, changing where the Files API (currently in preview) keeps contents does not carry existing files over to the new location. They stay where they were first stored. The safe step after a change is to retain the previous file store, the bucket or directory that the server used before.